A property management firm has four Claude-powered pieces: a tenant chat that types out replies live, a dispatcher that books repairs from tool calls before the reply finishes, a thread that carries on after interruptions, and a monitor for an agent session. An architect asks which ones must cope with a reply being stopped midway.

All four match the cases in which streaming refusals matter. A streaming refusal is a safety classifier halting a response for a possible policy violation.

- Showing text as it arrives: discard it when `stop_reason` is `"refusal"`.
- Acting on partial output: wait for the stop reason before running a tool that changes anything.
- Continuing after an early stop: remove the declined turn from the history.
- Following a Managed Agents session (beta on the Claude API and Claude Platform on AWS): check `stop_reason.type` and `stop_details.type` on `session.status_idle`.